**Q: I figured RAG was just a smarter way of wording my prompt to Claude. Is there anything to build?**

Yes. Retrieval Augmented Generation (RAG) takes more than prompt wording, and an application on the Claude API needs two extra pieces to use it.

The first is a preprocessing step that breaks your documents into chunks, meaning smaller portions of text. You must choose how to cut them, for instance into equal-sized portions or along headers and sections.

The second is a search mechanism that takes a user's question and finds the "relevant" chunks. For a question about a company's risks, it should locate the "Risk Factors" section of a financial report.

Only then do you assemble the prompt from the question and the chunks found. This is more work than including the whole document in the prompt.